**Q: I've already sent a few prompts to Claude through Bedrock. I assume the Claude Academy Bedrock course stops at that hello-world level, so can I skip it?**

It goes well beyond that level. "Claude with Amazon Bedrock" teaches the use of Claude models through the AWS Bedrock API, starting with basic requests and continuing through advanced agent implementations. Along the way you make API calls, implement tool use, build RAG (retrieval augmented generation) pipelines and work with MCP (Model Context Protocol) servers. The course also shows how to use Claude Code and computer use for automation. Your first prompts overlap with the opening material only, and the tool, retrieval, MCP and agent topics come later in the course.